**All async work is done, yet the request is rejected**

An agent built on the Claude Messages API has delivered final output for each of its async tool calls, so its code withdraws the wait tool with a `tool_removal` block. The next request fails with status 400. The history still contains the old running and late results, and those blocks are what count, whether or not any call is still active. While they remain in `messages`, the wait tool has to be available after the final message. The error text contains `must leave the wait tool available after its last message`.